**Review bot keeps relearning our conventions**

*Our pull-request bot runs on `claude-sonnet-5-6` through the Claude API. Each run, reviewers correct it on the same naming rules, and by the next run the corrections are gone. Pasting every old thread into the prompt can't be the fix, can it?*

Lost knowledge between conversations is the problem the memory tool addresses. It gives Claude a directory of memory files that persist from one session to the next. The bot can save a naming rule to a file today and read it back on a later run, so what it knows accumulates without all of it sitting in the context window. The tool is client-side, so your application stores the files. The request entry is:

```python
tools=[{"type": "memory_20250818", "name": "memory"}]
```

It works with all Claude 4 and later models.